To fit an interactive p5.js artwork into one HTML page, only the library itself comes from outside, through this tag pointing at version 1.7.0 on cdnjs:

```html
<script src="https://cdnjs.cloudflare.com/ajax/libs/p5.js/1.7.0/p5.min.js"></script>
```

The rest is written into the page. Styles go in an inline `<style>` block, and the body holds two divs:

```html
<div id="canvas-container"></div>
<div id="controls">
  <!-- All parameter controls -->
</div>
```

A final inline `<script>` carries the parameter objects, classes, functions, `setup()`, `draw()` and UI handlers. This layout is the single-artifact structure that the algorithmic-art skill in Anthropic's anthropics/skills repository gives Claude.